Release notes for a meditation app are about to be drafted by Claude on every merge. The script works on the lead developer's machine, where she signed in with `ant auth login`, and her first idea is to repeat that step in the build pipeline.

That sign-in is the route recommended for local development: the `ant` CLI opens a browser and, the first time, a person picks a workspace. For code that calls the Claude API from CI (continuous integration), Claude Platform points to Workload Identity Federation instead. The same applies to code that runs on a server with an identity provider.

The team therefore ends up with two setups. Developers keep using `ant auth login` on their laptops, and the pipeline job is set up with Workload Identity Federation. If the script later moves to a server that has an identity provider, Workload Identity Federation fits there as well.